**Q: Our heavy jobs go to a cluster that uses SLURM. My understanding is that Claude Science can send parameter sweeps there. Is that so?**

Yes. Anthropic's Claude Science product guide lists "Parameter sweeps and ML modeling dispatched to SLURM or remote GPU" among its analysis use cases. Two kinds of work are named, parameter sweeps and ML (machine learning) modeling, and two destinations are named: SLURM, the cluster job scheduler, and a remote GPU. The use case belongs to the stage the guide calls "Analyze," in which Claude Science runs end-to-end pipelines with kernels that persist, agents that QC (quality-check) their own outputs, and branching for alternative approaches.